A freelance marketing assistant is preparing outreach for a plumbing contractor. Looking at a sheet of emails and phone numbers, he needs to tell which ones somebody confirmed and which ones are educated guesses.

The lead-finder skill in Anthropic's Small Business plugin requires every contact row to carry a confidence level, and its output template says this is not optional. There are three values. A contact marked "verified" has an address or number that came from a source confirming it. One marked "inferred" was constructed from a pattern, such as a standard email format. One marked "unknown" means no route was found.

In the XLSX prospect list, the value appears in the Contact confidence column, sixth in order. The assistant can read it on any row and know whether the address was confirmed, built from a pattern, or never found.